**Is `"X-Api-Key": null` still valid in TypeScript?**

*For ages we've built a keyless client with `defaultHeaders: { "X-Api-Key": null }`, since our gateway stamps the credential on each call. That carries over to the new major version, doesn't it?*

It doesn't. In v0 of the Anthropic TypeScript SDK (`@anthropic-ai/sdk`), a client without a credential could signal that with either `"X-Api-Key": null` or `Authorization: null` in `defaultHeaders`. Version 1, which uses Claude API version `2026-10-21`, accepts `Authorization: null` alone:

```typescript
const client = new Anthropic({
  defaultHeaders: { Authorization: null }
});
```

The v1 SDK sends API keys as `Authorization: Bearer <key>`. Review the gateway as well: one that sets `X-Api-Key` falls under the same migration to `Authorization`, although the Claude API accepts a key in either header.